**Defaults applied when `jwks` and `check_jti` are left out**

OIDC discovery for signing keys and JTI replay protection are what a federation issuer gets when the registration request mentions neither. In Anthropic's GitHub Actions example, the returned object includes `"check_jti": true` and a `jwks` object with `"type": "discovery"`, although the request sent only `issuer_url` and `name`. With discovery and no `discovery_base`, the issuer URL must be publicly reachable over HTTPS. This two-field body is the smallest request for the Claude API's Create Federation Issuer endpoint, `POST /v1/organizations/federation_issuers`, used for workload identity federation.